Anthropic auth is the sole credential required to run the Chat SDK × Claude Managed Agents quickstart, a browser research analyst in anthropics/claude-quickstarts. Nobody has to create a Slack or WhatsApp app, verify a webhook or open a tunnel, because the demo picks the web adapter for its chat surface. That adapter is one of 15+, ranging from Slack and Teams to Discord and WhatsApp, that sit behind one type-safe handler in what the quickstart's README calls a universal chat layer: Vercel's Chat SDK.